Arguments to `with_middleware()` in the Anthropic Python SDK are passed one by one: each middleware, a function that intercepts requests and responses, is its own argument. The `Anthropic` constructor differs, because its `middleware` parameter takes a list. In the client copy that `with_middleware()` returns, the client's middleware comes first and the added middleware comes last. That copy shares the client's HTTP client and should not be closed.

```python
from anthropic import Anthropic


def first(request, call_next):
    return call_next(request)


def second(request, call_next):
    return call_next(request)


client = Anthropic(middleware=[first])
copy = client.with_middleware(second)  # order: first, second
```